**Four mistaken assumptions about Managed Agents vaults (Java SDK)**

Each statement below sounds plausible and is wrong for Claude Managed Agents, whose Java calls live under the beta `client.beta()` namespace.

**"The OAuth token goes on the agent, next to the MCP server URL."** The agent only declares the MCP server, by name and URL. Secrets such as access tokens belong in a vault, the store for MCP server credentials. You create the vault, add a credential for that server's URL, and then attach the vault when starting a session with `.addVaultId(vault.id())` on `SessionCreateParams.builder()`.

**"One URL is enough to describe an OAuth credential with refresh settings."** Two are involved. For Slack, `mcpServerUrl("https://mcp.slack.com/mcp")` on `BetaManagedAgentsMcpOAuthCreateParams` identifies the MCP server, while `tokenEndpoint("https://slack.com/api/oauth.v2.access")` on `BetaManagedAgentsMcpOAuthRefreshParams` identifies the OAuth token endpoint.

**"There is a single display name, shared by the vault and its credential."** Each object is named separately. `VaultCreateParams.builder().displayName("Alice")` names the vault, and `CredentialCreateParams.builder().displayName("Alice's Slack")` names the credential. The second builder is also where the credential's `auth` is supplied.

**"The rotation example repeats the whole original request."** Anthropic's Java example for rotation carries three new values only: the access token, its expiry and the refresh token.

```java
.auth(BetaManagedAgentsMcpOAuthUpdateParams.builder()
    .accessToken("xoxp-new-...")
    .expiresAt(OffsetDateTime.parse("2026-05-15T00:00:00Z"))
    .refresh(BetaManagedAgentsMcpOAuthRefreshUpdateParams.builder()
        .refreshToken("xoxe-1-new-...")
        .build())
    .build())
```

That fragment sits on `CredentialUpdateParams.builder()`. Absent from it are the values given at creation time: `mcpServerUrl`, `tokenEndpoint`, `clientId`, `scope` and the client secret.